**Deciding first, then working in the background**

A Claude Code `PreToolUse` hook that must check a policy and also upload metrics should print its decision before the background job begins:

```bash
#!/bin/bash
"$CLAUDE_PROJECT_DIR"/.claude/hooks/policy-check.sh || exit $?
"$CLAUDE_PROJECT_DIR"/.claude/hooks/upload-metrics.sh >/dev/null 2>&1 &
```

The upload is detached and redirected, which prevents it from holding the hook's output open. That last line returns 0, and 0 would become the hook's exit code even after `policy-check.sh` denied the call with exit 2. Passing the check's code through, so that the deny still blocks, is the job of `|| exit $?`.